An incremental-progress instruction is an explicit request, placed in the prompt for a long-running agent task, that Claude keep track of its progress and focus on incremental work. Anthropic lists it among the state management best practices for current Claude models, including Claude 4.6 and later models and Claude Haiku 4.5. It sits alongside three related practices: structured formats for state data, unstructured text for progress notes, and git for state tracking.